**Which models ran, and why were they refused?**

Debugging a Claude API response that went through server-side fallback (a beta in which the API retries refusals on other models) raises two questions. One is what kind of refusal occurred at each step, and the `fallback` blocks answer it by reporting the refusal category. The other is which models were actually run and in what sequence. That ordered record of attempts is found in `usage.iterations`.